Prompt caching on the Claude API charges for cache writes as a multiple of the model's base input token price, and the multiple depends on the entry's TTL (time to live). Tokens written with a 5-minute TTL cost 1.25 times the base input price. Tokens written with a 1-hour TTL cost 2 times that price. On Claude Opus 5.6, where base input is $4 per million tokens (MTok), the two write prices work out to $5 / MTok and $8 / MTok.